**Q: What is `TokenEndpointAuth` for in the Go vault credential types? Autocomplete shows a long union name and I can't tell what to put in it.**

That field is where the OAuth client secret goes. For an MCP OAuth credential in a Claude Managed Agents vault, the `Refresh` struct holds `ClientID` directly, while the secret is a level further down, inside the union's `OfClientSecretPost` variant:

```go
Refresh: anthropic.BetaManagedAgentsMCPOAuthRefreshParams{
    TokenEndpoint: "https://slack.com/api/oauth.v2.access",
    ClientID:      "1234567890.0987654321",
    RefreshToken:  "xoxe-1-...",
    TokenEndpointAuth: anthropic.BetaManagedAgentsMCPOAuthRefreshParamsTokenEndpointAuthUnion{
        OfClientSecretPost: &anthropic.BetaManagedAgentsTokenEndpointAuthPostParam{
            ClientSecret: "abc123...",
        },
    },
},
```

`ClientSecret` is a plain string, and `OfClientSecretPost` takes a pointer. This fragment is part of `anthropic.BetaManagedAgentsMCPOAuthCreateParams`, sent with the beta call `client.Beta.Vaults.Credentials.New`.